Before launch, a developer at a game-modding platform has one blank left in the configuration for an agent that converts mods to a new engine version: how long may a single reply be? Most conversions are quick to redo, but a few big ones represent many expensive turns.

On the Claude API this is `max_tokens`, which caps the length of one response. For agentic work, set it to 64,000. When a single cut-off attempt is costly, as with the big conversions, set it to 128,000, the maximum.

Two handling rules come with caps this size. Stream responses that large. Also check why each response ended, and treat `stop_reason: max_tokens` as a failure, so that a half-converted mod is never marked complete. The model cannot see the cap, so any cost saving should come from the effort parameter, which it can see.